Batch processing halves the standard token prices of Claude Fable 5.2 and Claude Mythos 5.2, and fast mode doubles them. The figures are USD per million tokens.

| | Input | Output |
| --- | --- | --- |
| Batch processing | $4 | $20 |
| Standard | $8 | $40 |
| Fast mode | $16 | $80 |

Both models use this same set of rates.